**Briefing: where Dremio Cloud queries run**

*What it is.* Dremio Cloud is an entry in the Claude marketplace for analyzing lakehouse data and drawing insights from it. The entry carries an "Add to Claude" option, and the product behind it is Dremio's Model Context Protocol (MCP) server, which AI agents use to work with the data.

*Where the work happens.* According to the Dremio Cloud listing, a query sent through the MCP server is executed directly on the data in the lakehouse. Three names are given in parentheses for that data: Iceberg, Parquet and Delta. The listing's phrase for the consequence is "no data duplication or movement," which rules out both making a second copy of the data and relocating it in order to run the query.

*What agents get in return.* Dremio says that agents on its MCP server benefit from the same semantic consistency and the same performance that teams rely on for analytics and BI (business intelligence). The point of comparison in this claim is the existing analytics and BI work that teams already do.

*Whose claims these are.* Both the in-place execution claim and the consistency and performance claim come from Dremio's marketplace listing, and they should be attributed to Dremio when repeated.